**Q: I've always thought of `output_config.effort` as an output-only setting. Why would anyone warn me that it interacts with Claude's prompt caching?**

Despite its name, the top-level `output_config.effort` in the Claude Messages API shapes the rendered prompt. It applies to the whole request. If one request uses `medium` and the next uses `high`, the prefixes cached from earlier turns of the conversation can be invalidated, in whole or in part.

Sending a new top-level value is still a valid way to run a later part of a conversation at another level. It just puts the cache at risk. To change levels and keep the cache, use per-message effort, which sets the level with a `system` message in `messages`, on a model that supports it.